# Hand-copied interfaces that the TypeScript SDK already exports

For a restaurant-booking assistant that fills in reservation pages, a Node developer has typed out his own interfaces for click arguments and page results. They duplicate types that ship with the Anthropic TypeScript SDK.

The SDK's browser toolset, in beta, supports a custom driver (the class that operates the browser for Claude's browser use tool), and its names come from two paths. `@anthropic-ai/sdk/helpers/beta/toolsets` exports the base class, `ToolError`, and the result, options and context types. `@anthropic-ai/sdk/resources/beta` exports the input types for each action.

```typescript
import {
  BetaAbstractBrowserToolset20260801,
  type BetaBrowserNavigateResult,
  type BetaBrowserToolsetOptions,
  type BetaScreenshotResult,
  type BetaToolsetCallContext,
  type BetaURLContext,
  ToolError
} from "@anthropic-ai/sdk/helpers/beta/toolsets";
import type {
  BetaBrowserLeftClickInput,
  BetaBrowserNavigateInput,
  BetaBrowserScreenshotInput
} from "@anthropic-ai/sdk/resources/beta";
```

Only the base class and `ToolError` are imported as values; the other names are type imports.